**Q: Checking my understanding of the Anthropic Terraform provider: to block URLs from every custom tool on a Bedrock agent, I need `none`, since an empty `only` list isn't accepted. Correct?**

Correct. In the `anthropic_beta_bedrock_agent` resource, `web_fetch.url_sources.client_tool_results.only.tools` lists the custom tools whose results contribute URLs that the `web_fetch` tool may fetch. That list needs at least 1 entry and allows at most 128, and every entry must have a different name. An empty list is rejected, so "none" is the way to allow no tool's results. Each name placed in the `only` list also has to be a custom tool in the same `tools` array.

```terraform
client_tool_results = { none = {} }
```